**How do I look up whether a service account belongs to a particular workspace through the Claude API?**

Use the Get Service Account Workspace Member endpoint, which is part of the Claude API's beta organization API. It retrieves one service account's membership in one workspace:

```
GET /v1/organizations/workspaces/{workspace_id}/service_accounts/{service_account_id}
```

Put the workspace's ID and the service account's ID into the path. The response is the membership record for that pair, and it includes the `workspace_role` that the service account has in that workspace. The call needs an OAuth access token with the `org:admin` scope, and Admin API keys are not accepted. An archived workspace gives a 400 error, and an archived service account gives a 404 error.